**Beginner question: the response stopped with `pause_turn`. Which method on the SDK's thread object picks it back up?**

Use the ordinary send method and pass it no messages. The Claude SDK helper for message threads (a beta feature that keeps the conversation on the server, header `message-threads-2026-08-12`) treats an empty send after a `pause_turn` response as a request to resume it. You don't need to write a new user message.

The method name varies by SDK language:

- Go and C#: `Send()`
- Ruby: `send_message()`
- Python, TypeScript, Java, and PHP: `send()`

The same no-message call has a second use: after a dropped stream, it resends the interrupted turn.